"Anthropic has turned off your profile for now" is the message an owner sees when Anthropic turns off their Claude profile. If the restriction is lifted, the profile stays private until the owner makes it public again. Owners who think Anthropic made a mistake, or who have fixed the problem, can reply to Anthropic's email or contact support. A mistake you made in your username can also go to support, but a change isn't promised. Claude profiles are in beta on Ultra plans.